Marta contributes to a repository whose project settings fix one model for Claude Code sessions. She prefers a different one, and she wants her choice to survive closing and reopening the terminal. On some mornings she also can't tell why a session started on a particular model.

Claude Code 2.1.117 addressed both concerns by improving `/model`, the command for picking a model. A selection made there now persists across restarts, even when the project pins a different model. The release also changed the startup header, which shows when the active model comes from a pin, whether that pin is set by the project or by managed settings.

So Marta runs `/model` once and picks the model she wants. To check whether a pin is supplying the active model, she reads the header at launch.